# Questions and Answers: Shared and Paired Scopes in Zoom Contact Center

The answers below draw on the granular OAuth scopes reference in the partner-built Zoom plugin for Claude, at `partner-built/zoom-plugin/skills/oauth/references/granular-scopes.md` in `anthropics/knowledge-work-plugins`. That file gives the OAuth scope or scopes listed for each Zoom API endpoint.

**Can one endpoint have two scopes?**
Yes. "List voice call logs" appears with `contact_center:read:voice_call_log:admin` and again with `contact_center:read:voice_call_log:master`. "List SMS logs" is paired the same way, with `contact_center:read:sms_log:admin` and `contact_center:read:sms_log:master`.

**Can one scope serve several endpoints?**
It often does. Updating a queue, changing its interrupt settings and assigning a queue menu based interrupt all map to `contact_center:update:queue:admin`.

**Does `contact_center:delete:queue:admin` only delete queues?**
No. Besides single and batch queue deletion, the reference lists it for removing a queue's interrupt menu configuration and for deleting an attendee from a scheduled callback event.

**Which scope lists email message history?**
That is `contact_center:read:engagement_log:admin`, which is also the scope for work item message history.

**How does the "List message history" endpoint differ?**
It uses the `messaging` resource, with the scope `contact_center:read:messaging:admin`.

**What does an app need to send a message?**
The "Send a message" endpoint, the only entry in the Contact Center Messaging table, is listed with `contact_center:write:messaging:admin`.